While writing onboarding notes for a wine-pairing app, a developer lists each capability the app uses, including the one that lets Claude open winery pages. The notes have one column for zero data retention (ZDR) and another for HIPAA. Having found "Eligible" for the first, the developer copies it into the second.

The second cell is wrong. The capability is Claude Platform's web fetch tool, `web_fetch`, which retrieves full content from specified webpages and PDFs, and its two statuses differ:

| Item | Status |
| --- | --- |
| Zero data retention | Eligible (restrictions apply to Covered Models) |
| HIPAA | Not eligible |

ZDR eligibility does not carry over to HIPAA, so any workload that requires HIPAA eligibility cannot rely on `web_fetch`. The ZDR cell deserves a footnote too: `web_fetch_20260209` and later versions are not eligible for Legacy ZDR or EFS ZDR by default.